Omar wrote a Model Context Protocol (MCP) proposal back when such proposals were filed as GitHub issues, and his blog links to it. Hearing that the process moved to files, he worries that he must rewrite his work and repair his links.

Neither task is required. SEP-1850, the MCP process proposal created 2025-11-20 that introduced the pull request workflow, says existing issue-based SEPs (MCP's proposals) remain valid with no migration, and historical GitHub Issue links continue to work. Maintainers may backfill older SEPs into the `seps/` directory for archival purposes, but that is optional.

Omar leaves his old proposal and blog posts alone. When he writes his next one, it should reference the new file locations in `seps/`. SEP-1850 has Final status and is preserved as a historical record, so later changes aren't reflected in it.